# Design note: scope, channel, and thread in Claude Tag

Claude Tag places Claude in a team's Slack workspace and arranges its state in three nested levels.

| Level | What lives there |
| :- | :- |
| Scope | Identity and access, set by an admin |
| Channel | Memory, plus workspace notes shared from public channels |
| Thread | Work in progress |

A scope contains channels, and each channel contains threads. A scope might hold `#platform-eng` and `#gtm-west`, with a thread such as "fix checkout latency" inside one of them. One-to-one DMs with Claude fall outside every scope and run on your own account. An Owner can turn DMs off for the entire organization.

**Memory is attached to places.** Like access, it follows the channel and accumulates for the team instead of for an individual. Public and private channels each get their own notes, which Claude reads while working there.

**Automated work inherits the channel's reach.** A routine is work that fires on a schedule, a channel watch, or a repository event. Its session starts the same way as one a person triggers and goes through the same loop, using the channel's connections. A recurring digest or a watcher thus has exactly the access of a request typed in that channel. A task that someone tags Claude into runs in its thread's session, and the sandbox, the computer where Claude runs commands, is released when the work is done.

**Configuration changes are not announced to running threads.** If an admin adds a connection, plugin, skill, repository grant, or custom instruction after a thread has started, that thread isn't told. New threads begin from the scope's current configuration, so the way to see the result of a scope change is to open a fresh thread.